What should the second set of containers be called, and which one starts first? A car-rental company's developer has edited `config/` for the link between Claude and the fleet database, and he was about to invent a name and launch everything together.

The no-gap Docker Compose change for an MCP tunnel in Claude Enterprise, usable when its four conditions hold, answers both. Record the running project's name as `OLD` and a timestamped name as `NEW`, then start only the proxy in the new project. Run this in the install's deployment directory, in the shell used for all steps:

```bash
OLD=$(docker compose config | sed -n 's/^name: //p'); NEW=mcp-tunnel-$(date +%s)
docker compose -p "$NEW" up -d mcp-proxy && sleep 5 && docker compose -p "$NEW" logs mcp-proxy
```

Go on only if the log shows `mcp-proxy listening`. Otherwise, remove the new project with `docker compose -p "${NEW:?}" down` and immediately undo or correct the edit.